An "already exists" error can appear while you set up Claude's customer-managed encryption keys (CMEK) with Azure Key Vault, at the step where `az ad sp create --id 8635ae1a-3e5d-44e8-a4ed-e0f614466f87` adds Anthropic's service principal. Normally you'd copy `id` from that command's output. The principal is visible in the portal as `anthropic-cmek-client-us` under **Microsoft Entra ID > Enterprise applications** once you clear the default application-type filter and search. To fetch its `id` after the error, run `az ad sp show`:

```bash
az ad sp show --id 8635ae1a-3e5d-44e8-a4ed-e0f614466f87 --query id -o tsv
```